**Matching a capability to its EFS feature name**

When a platform offers Enterprise Frontier Safeguards (EFS) on Claude Platform, each thing a customer's traffic may use corresponds to one named feature. Running in a workspace where Anthropic Human Review is turned off is covered by `human_review_exemption`. A bucket held by the platform or by the customer falls under `storage`, while an encryption key held by either of them falls under `cmek`. Access to models that normally require data retention is `data_retention_exemption`. All four appear on the customer's user profile under `programs.efs.features`.